`ResultError` is an exported exception that version 0.2.140 of the Claude Agent SDK for Python added as a subclass of `ProcessError`. The SDK raises it when the CLI exits after a terminal error result, where it previously raised a bare "exit code 1" error. The exception carries `subtype`, `errors`, `result`, `api_error_status`, `terminal_reason`, `session_id` and the raw `data` dict, so callers can branch on the failure reason without string matching.

```python
try:
    ...  # run the agent
except ResultError as err:
    print(err.subtype, err.api_error_status, err.terminal_reason)
```